Oskar typed a dozen tool names by hand into the permission rules for his company's ticketing server, and he suspects a typo somewhere. His current method is to read the list against the server's tools, one line at a time, on a second monitor.

Claude Desktop on 3P can do that comparison for him. In Claude Desktop 18.19841.0 or later, the diagnostic report checks a managed MCP server's `toolPolicy`, the set of per-tool rules in the server's entry. The report lists each name in the policy that matches none of the server's tools, so a misspelled name shows up there.

Two conditions apply. The check happens while the server is connected, so Oskar makes sure the ticketing server is connected before he looks at the report. The report also doesn't check an entry whose `transport` is `policy-only`.